Suppose a Claude Managed Agents session has to work on a CSV that sits on your disk. Handing it over takes two steps in a fixed order: upload the data, then create the session with the ID that the upload returned. In TypeScript, the first step is the beta method `client.beta.files.upload`.

```typescript
import fs from "fs";

const file = await client.beta.files.upload({
  file: fs.createReadStream("data.csv"),
});

// agent and environment were created earlier
const session = await client.beta.sessions.create({
  agent: { type: "agent", id: agent.id, version: agent.version },
  environment_id: environment.id,
  async_tools: { type: "enabled" },
  resources: [{ type: "file", file_id: file.id, mount_path: "/data.csv" }],
});
```